**What happens to my Cowork and Claude Code sessions when we go from Claude Enterprise to Claude Desktop on a cloud provider?**

That depends on where the sessions live. The import wizard in Claude Desktop on 3P (Claude Desktop on a third-party provider) has a Cowork & Code step for sessions already on your computer. It copies them rather than moving them, and you choose how far back to go. The step isn't available if your admin limits import to specific organizations.

Cowork and Code sessions in the cloud aren't imported at all. Finish or download that work before your cutoff date, the last day your organization lets users access work in claude.ai.